A developer connecting a log search product to Claude Platform's Compliance API is refused on a new call and starts guessing which permission to request.

The response removes the guesswork. When a key lacks a required scope (a named permission carried by the key), the error has the type `permission_error`, and its message lists what the key holds next to what the call requires:

```json
{
  "error": {
    "type": "permission_error",
    "message": "Missing required scopes. Got: ['read:compliance_activities'] Needed one of: ['read:compliance_user_data', 'read:org_audit']"
  }
}
```

Here the key holds only `read:compliance_activities`. "Needed one of" means that either `read:compliance_user_data` or `read:org_audit` would satisfy the call. The developer creates a key carrying one of them and resends. In code, the product should match on the status and `error.type`, and display the message for a person to read, since its wording might change.